Claude Enterprise obtained through AWS Marketplace is a claude.ai plan, and claude.ai is the Claude chat product. It is managed at claude.ai and is not an API platform. Claude Platform on AWS is also billed through AWS Marketplace, but it is a distinct product, and the two differ in account behavior and migration behavior. The Claude Help Center covers the Claude Enterprise plan.